After a trade show, a marketing coordinator has a batch of new contacts to follow up with. He needs to group them, set up a series of outreach messages, and leave to-do items for colleagues.

His company uses Clarify as its CRM (customer relationship management system), and the Clarify plugin for Claude is described as handling this kind of work. According to its Claude marketplace listing, the plugin can create tasks, lists and outbound sequences automatically. An outbound sequence is a series of outreach messages to prospects. The listing names these tools for lists and campaigns:

- Lists: `get-lists`, `create-list`, `update-list`
- Campaigns: `create-campaign`, `get-campaign`, `list-campaigns`, `update-campaign`

The coordinator connects Clarify to Claude and states in conversation what he needs: a list for the trade show contacts, an outbound sequence, and the follow-up tasks.